Noor's desktop app shows a blank screen while a session opens, because a `SessionStart` hook spends time preparing the workspace. She wants users to watch that preparation as it happens and assumes she must wait until startup finishes.

In the TypeScript Agent SDK, Claude Code delivers `SDKHookStartedMessage`, `SDKHookProgressMessage` and `SDKHookResponseMessage` to the message stream immediately, including while a `SessionStart` or `Setup` hook is still running during session startup. The three messages mark a hook beginning, running and finishing, with the subtypes `hook_started`, `hook_progress` and `hook_response`. Noor can render them on her loading screen as they arrive.

Two conditions apply. If she starts the session with `startup()`, the messages reach her once she calls `.query()` and iterates the result. Also, Claude Code v2.1.169 through v2.1.203 sent them in one batch after such a hook completed, and v2.1.204 restored live delivery.